Rafael administers a launch script that starts Claude Code with flags blocking some tools and allowing others. Developers have begun spawning helper sessions from it, and he needs to know whether his flags follow them.

In Claude Code's agent teams, the session his script starts is the lead, and the helpers are teammates. An in-process teammate, viewed from the agent panel, runs under the lead's live allow and deny rules, so `--disallowedTools`, `--tools`, and `--allowedTools` all apply to it. A split-pane teammate, which has its own pane, starts with the lead's command-line deny rules and tool list from `--disallowedTools` and `--tools`; this requires Claude Code v2.1.309 or later. `--allowedTools` isn't passed to a split-pane teammate.

Rafael checks that developers using panes run v2.1.309 or later. Agent teams are experimental, enabled by `CLAUDE_CODE_EXPERIMENTAL_AGENT_TEAMS=1`.